Data Agent Kit Starter Pack, a plugin in the Claude marketplace, has skills for four kinds of data work on Google Cloud. They help a user architect complex data pipelines, transform data with dbt, and write Spark and BigQuery SQL notebooks. The fourth area is orchestrating end-to-end workflows across the data ecosystem of Google Cloud, which the listing also abbreviates as GCP.